**Q: My dashboard filters Anthropic SDK spans on `http.request.resend_count = 0` to find calls that went through on the first try, and it returns nothing. What's wrong?**

The attribute isn't written as zero in that case. On an Anthropic SDK OpenTelemetry span for a request, `http.request.resend_count` is absent when the SDK didn't resend the request, so filter for spans that lack the attribute instead. When present, it's an integer giving the number of times the SDK resent the request. It counts resends for any reason, a retry being one example. Since an SDK span such as `anthropic.files.upload` covers its whole request with retries included, this attribute is where resends become visible.